**Code review: the Level 2 retrieval and answer functions**

Under review are two Python functions from the Claude Cookbook guide to Retrieval Augmented Generation (RAG), published July 2, 2024. The intended Level 2 design, called summary-indexed retrieval, is to find the top k most similar chunks, give the model each chunk's heading, summary and full text, and answer from that enriched context.

```python
def retrieve_level_two(query, db):
    results = db.search(query, k=3)
    context = ""
    for result in results:
        chunk = result["metadata"]
        context += f"\n <document> \n {chunk['chunk_heading']}\n\nText\n {chunk['text']} \n\nSummary: \n {chunk['summary']} \n </document> \n"
    return results, context
```

**Retrieval matches the design.** The function asks for three results, wraps the heading, text and summary of each one in `<document>` tags, and returns the raw results together with the concatenated context string.

```python
def answer_query_level_two(query, db):
    documents, context = retrieve_base(query, db)
    prompt = ...  # query, documents and instructions
    response = client.messages.create(
        model="claude-haiku-5-5",
        max_tokens=2500,
        messages=[{"role": "user", "content": prompt}],
    )
    return get_text(response)
```

**The prompt is clearly delimited.** Its full text places the question inside `<query>` tags and the context inside `<documents>` tags. The instructions ask Claude to remain faithful to the context, to deviate only when it is 100% sure that it already knows the answer, and to skip preamble such as "Here is the answer".

**The model call is a single turn.** One user message goes to `claude-haiku-5-5` with `max_tokens=2500`.

**One line needs attention.** The first line of the answer function calls `retrieve_base(query, db)`, a different retrieval function, instead of `retrieve_level_two`. The context in the prompt is therefore whatever `retrieve_base` builds. Anyone who wants the prompt to contain the context string assembled above should change that call to `retrieve_level_two(query, db)`, which returns the same kind of pair that the line unpacks.